**Self-test: four questions on the limits of Claude thinking**

Thinking is Claude's step of working through a problem before it answers. Try each question before you read the answer.

**1. True or false: since all Claude models can think, one `thinking` value works on all of them.**
False. Thinking is available on every model, yet each model has its own default and its own accepted values. `"disabled"` is an example: a few models take it in the Messages API, and others may not.

**2. A teammate wants to add `"thinking": {"type": "disabled"}` to a Managed Agents agent definition. Where does it go?**
It has no place there. The agent definition includes no `thinking` field, so you can neither turn thinking off nor configure it that way. Thinking stays on, and the tuning control is effort, which you set on the agent's model.

**3. Which Google Cloud offering lists thinking for both the Messages API and Managed Agents?**
The answer is Claude Models on Google Cloud (Anthropic managed). Claude Models on Google Cloud (Google managed) lists thinking for the Messages API only.

**4. A HIPAA-enabled organization sends a Messages API request with the `thinking-display-titles-2026-12-01` beta header. What comes back?**
The request returns a 400 error. That header belongs to thinking titles, which show a short status line while Claude thinks. Titles aren't HIPAA eligible, even though thinking as a feature is. The error follows from sending the header, so such an organization leaves it out of its requests.